**Q: What monthly image volume can Wedia handle with Claude doing the metadata?**

A: Between 20,000 and 30,000 new client images per month, with metadata generated automatically. Anthropic's case study on Wedia Group, a digital asset management provider, says that after integrating Claude the company could easily process that volume, which removed a major bottleneck in its workflow. The range matches the demand described by Olivier Grenet, Wedia's CTO and co-founder, who said Wedia has clients producing 20,000 to 30,000 images a month. Manual tagging of client content had been time-consuming and had led to inconsistent or incomplete metadata.